Nkechi's company runs Claude Code through Amazon Bedrock. She keeps a test run in one terminal and feature work in another, copying results between them by hand because she assumes that sessions can't talk to each other on a third-party provider.

They can. Cross-session messaging between Claude Code sessions on the same machine works on every provider, including Amazon Bedrock, Claude Platform on AWS, Google Cloud's Agent Platform and Microsoft Foundry. It also works in sessions that run with feature-flag fetching off. On those providers, and with flag fetching off, same-machine messaging requires Claude Code v2.1.248 or later.

Nkechi checks `claude --version`, updates past that minimum, and asks Claude to get the test status from her other terminal. Finding cloud sessions or sessions on other machines remains unavailable on those providers.